# Decision guide: where each Claude API key task belongs

Handling a Claude API key, especially after a suspected leak, involves several places. This guide matches each task to the right one.

| Task | Where it belongs |
|---|---|
| Delete an existing key or generate a new one | The API keys page in the Claude Console |
| Save a newly generated key | A secure location, such as a secrets management system |
| Report suspicious API activity that persists, or raise another concern | Anthropic's Support team |

**Choose the Claude Console for deleting and creating keys.** The API keys page is at platform.claude.com/settings/keys, and you reach it by logging into your Claude Console account. This is self-service work that you do yourself on that page.

**Choose a secure store for keeping a key.** Once you have generated a key, make sure that it is saved somewhere secure. One suitable option is a secrets management system, a tool designed for holding credentials such as API keys.

**Rule out version control.** A repository that tracks your source code is a place to avoid for a Claude API key. That holds for a replacement key as much as for the original.

**Choose Support when revoking didn't settle the matter.** Suppose that you have already deleted a key you believed was compromised, and you still see API activity that looks suspicious. At that point, contact Anthropic's Support team. The same team handles any other concerns that you have about the situation.